**Q: All my search checks in Claude Code are Bash hooks, since Glob and Grep aren't in the default set on Linux. Am I covered if I start using Code Mode?**

No, `Bash` checks alone leave a gap. On macOS, Linux, and WSL, Claude's ordinary searches do run as `find` and `grep` through the Bash tool, so `Bash` permission rules and hooks catch them. Code Mode is one of the cases where the dedicated tools return: the code that Claude writes there can call both Glob, which finds files by name pattern, and Grep, which searches file contents, by default.

If you check searches with `Bash` rules or hooks, add checks for both `Glob` and `Grep`. Covering just one of them leaves the other unchecked.